**Worked example: a monthly ad review with Opus Growth**

Suppose a marketer runs campaigns for an online shop on Google Ads, Meta Ads and Microsoft Advertising, and uses Opus Growth, a Claude marketplace plugin for managing ads by chat. The review relies on four capabilities that the plugin's listing claims.

The marketer starts by asking to see last month's accounts together. Opus Growth says it places accounts next to each other with identical dates and one shared metric, and it names Google Ads, Meta Ads, TikTok Ads, LinkedIn Ads, Microsoft Advertising and ChatGPT Ads for this view, so all three of the shop's platforms are included.

Before treating any campaign as unproductive, the marketer asks whether some sales are going unrecorded. The plugin looks for uncounted sales by checking conversion tracking jointly across Google Ads, Meta Ads, Google Analytics 4 (GA4) and Google Tag Manager.

Next comes wasted spend. Opus Growth names the campaigns, and the Google Ads and Microsoft Advertising search terms, that cost money and bring no sales. It then prepares a pause preview for the marketer to read.

The last step is a report for the shop's owner. One sentence is enough to request it, according to the listing. The result is a single PDF that combines ads data with GA4 and Google Search Console data, and the owner can read it without having an account.